**Should I just tell Claude more firmly to send a proper list of subtasks, or handle messy input in code?**

Handle it in code. Anthropic's Python orchestration mode example for the Claude API passes the `subtasks` input of its Workflow tool (the tool that fans work out to parallel subagents) through one helper:

```python
def normalize_subtasks(raw) -> list[str]:
    if isinstance(raw, str):
        try:
            raw = json.loads(raw)
        except json.JSONDecodeError:
            raw = raw.splitlines() if "\n" in raw else [raw]
    if not isinstance(raw, list):
        return []
    return [task.strip() for task in raw if isinstance(task, str) and task.strip()]
```

Three shapes work: a real array, an array JSON-encoded inside one string, and a newline-separated list. A string is parsed as JSON first. If parsing fails, the string is split into lines, or wrapped as a single item when it has no newline. Anything that still isn't a list yields `[]`. Blank entries and non-string entries are discarded, and the rest are stripped.